**How money and time work in the Claude Enterprise Spend Limits API**

The Spend Limits API, available only to Claude Enterprise organizations, caps what each member can spend. Reading its responses correctly depends on knowing the time window and the units.

The window is the `period`: the recurring interval over which a limit is enforced and after which spend resets. Together with `scope`, it identifies a limit, so each spend limit corresponds to one `(scope, period)` pair. The single supported value is `monthly`, and monthly spend resets on the first day of each calendar month at 00:00 UTC. Clients should still handle `period` as an open set instead of assuming that `monthly` is the only string they will ever see.

Money is expressed as strings in minor units of the organization's billing currency. For USD the minor unit is the cent, which makes `"50000"` equal to $500.00. To show dollars, parse the string as a decimal and divide by 100. Binary floating-point should be avoided for large values.

A member's effective row is the record of the limit that actually applies to that person. Its `amount` can be `null`, which means unlimited: there is no spend limit. An `amount` of `"0"` says something very different, namely that the member cannot use Claude beyond the usage included in their plan.

The field `period_to_date_spend` reports what the member has accrued since the current period began. It uses the same minor units but can carry a fraction, as in `"41280.125"`. When the spend reading is temporarily unavailable, the field might show `"0"`, so the figure is informational and should not be treated as transactional.